# Help desk reply: "Can we call Claude Mythos 5.1 with the `eu` prefix on Bedrock?"

Hello,

The short answer is that `eu` is not listed for Claude Mythos 5.1 on Amazon Bedrock's `bedrock-runtime` endpoint. The prefix at the front of an inference profile ID tells AWS where to route the request through cross-region inference (CRIS), and every model has its own list drawn from `global`, `us`, `eu`, `jp` and `au`.

Claude Mythos 5.1 (`anthropic.claude-mythos-5-1`) takes `global` and `us`. Claude Mythos 5.2 (`anthropic.claude-mythos-5-2`) adds `eu`, which gives you `eu.anthropic.claude-mythos-5-2`. Both are limited-availability models. Your organization can use them only if it has been verified through one of Anthropic's verification programs, for example the Cyber Verification Program.

The Fable models follow a matching prefix pattern, in case you are comparing them. Claude Fable 5.2 (`anthropic.claude-fable-5-2`) takes `global`, `us` and `eu`. Claude Fable 5.1 (`anthropic.claude-fable-5-1`) and Claude Fable 5 (`anthropic.claude-fable-5`) take `global` and `us`. No Fable model shows `jp` or `au`.

Before you change any code, please do three things:

1. Open the model's entry in AWS's Anthropic model cards. AWS adds prefixes over a model's life, so a card may differ from the lists above. Cards give the inference profile IDs with the regions where each works, and sometimes regions where the unprefixed base ID works.
2. Request access to Anthropic models if you haven't yet. In the AWS Console, go to Bedrock and then Model Access.
3. Look up your region in AWS's documentation on model availability by region, since Anthropic models aren't equally available everywhere.

Regards,
Platform support